When traffic to Claude on Google Cloud passes through a proxy that is already authenticated, the Python client does not need to attach a token of its own. The Anthropic SDK's `AnthropicGoogleCloud` class has a switch for turning token attachment off. It is set in the constructor only, since no environment variable maps to it, and it must not appear alongside the credential arguments (`credentials`, `token_provider`). The switch is `skip_auth=True`.